**Surely the value a thread hands back to its workflow is logged somewhere in Claude Managed Agents events? I need to store it per thread.**

It isn't. In Claude Managed Agents (beta), a workflow run is the server executing a program written by the primary thread's agent, and the run creates its own session threads. No event records the result that a run thread returned to the workflow.

What events do give you is completion. When a run thread is done, its `session.thread_status_terminated` event appears on the primary thread's stream, `/v1/sessions/{session_id}/events/stream`. You can also stream or list the thread's own events to examine its reasoning and tool calls, but none of them is a record of the returned result.